A binder campaign should not draw all its backbones from one generator: two or more different ones are called for. Options include BindCraft, BoltzGen, PXDesign, Proteina-Complexa, RFdiffusion or a successor to it, and the gradient-guided design recipe in the ESM cookbook, which works through ESMFold2. Where a generator outputs sequences along with backbones, the separate sequence design step for that batch is either dropped or run as a redesign. This requirement is part of step 1 in binder-gauntlet, from the anthropics/life-sciences repository.